**The `sk-ant-oat01-` prefix**

`sk-ant-oat01-` is how the `access_token` begins when a Workload Identity Federation exchange with Anthropic succeeds. In that exchange a workload presents an identity token, such as a JWT issued by Okta, and receives a short-lived access token for the Claude API. The response also carries `expires_in`, whose unit is seconds. Seeing the prefix together with that value verifies that the federation setup works.